**`modelPricing` fields in Claude Code**

`modelPricing` is a managed-only Claude Code setting (v2.1.242 or later) that reports spend at your organization's rates instead of list price. It takes two optional fields, `multiplier` and `overrides`. The `multiplier` is a number greater than 0 and at most 10, and it scales every cost Claude Code computes, including costs for models that have no `overrides` row. Values below 1 are discounts and values above 1 are markups. A markup needs v2.1.271 or later; earlier versions ignore it with a warning.

```json
{
  "modelPricing": {
    "multiplier": 0.85
  }
}
```